**We spent ages configuring connectors, custom roles, and model access in Claude Enterprise. Does any of that transfer to Claude Desktop on our cloud provider?**

Plan to rebuild it. The import into Claude Desktop on 3P, which is Claude Desktop on a third-party provider such as Amazon Bedrock or Google Cloud's Agent Platform, doesn't bring over connectors. They are part of the new configuration, and admins set them up there as managed MCP servers.

Custom roles and model access settings have to be set up again as well. That work happens in two places: at your provider and in the new Claude Desktop on 3P configuration.